**Design note: storing featured skill settings from Claude compliance activities**

This note covers a small history table filled from the Claude API's `GET /v1/compliance/activities` endpoint. Its rows come from `ClaudeOrganizationSettingsUpdated` activities, one row per entry in `updates`. Each entry supplies a `type` and may supply `previous_value` and `current_value`, the values immediately before and after the change, either of which can be null.

A boolean column would be enough for an entry such as `managed_agents_enabled`, which records a change to the organization's managed agents setting, as long as the column is nullable: its values are optional booleans or null. Featured skills in the standalone Claude Science desktop app need more, because three update types describe them.

The first is `claude_science_featured_skills_default_changed`, the organization-wide default. It has three states:

- `true` means featured skills not set individually are on for members.
- `false` means those skills are off.
- Null means the organization has no default of its own, so the plan default applies. In `current_value`, null shows that this change removed the default.

Collapsing null into `false` would lose the third state, so the table keeps it.

The other two types are `claude_science_featured_skills_enabled_list_changed`, for skills individually turned on for members, and `claude_science_featured_skills_disabled_list_changed`, for skills individually turned off. Their values are arrays of skill id strings. For these, null and an empty list both mean none, so normalizing null to `[]` is safe.

**Decision.** Store both values as raw JSON beside the `type`. Normalize null to an empty list only for the two list types, and leave it untouched for the default and for `managed_agents_enabled`.